**Q: Memory API from a `limited` sandbox: what's blocked, reads or writes?**

Writes are blocked for every key, and reads are blocked for outside keys. In Claude Managed Agents (beta, header `managed-agents-2026-04-01`), these Claude API calls already return 403 from a `limited` cloud sandbox, whichever organization owns the key:

- Creating, updating or deleting memory stores or memories
- Archiving a memory store
- Redacting a memory version

Reading memory stores, memories or memory versions returns 403 when the key belongs to an organization other than the session's. That read error reaches sandboxes in stages from December 14, 2026. Both rules concern Claude API calls only. Files in stores mounted under `/mnt/memory/` stay readable and writable as each store's access mode allows.